Counting the input tokens of an aborted request on Amazon Bedrock used to take a one-token request from the Claude apps gateway. In Claude Code 2.1.260 the gateway moved to AWS's free CountTokens API, for which `bedrock:CountTokens` must be granted. A separate gateway addition in that version dealt with identity providers that send back an id_token on refresh only if `openid` is requested again. The option for that case is `oidc.scope_on_refresh`.